**Decision guide: what an organization needs for each part of the Compliance API**

Three separate conditions govern the use of Anthropic's Compliance API. One concerns who can enable it, one concerns which keys can read the Activity Feed, and one concerns which organizations can read chats, files, and projects.

*Can you enable it without contacting Anthropic?* You can if you are an admin of an eligible standalone Claude API or Claude Platform on AWS organization. According to Anthropic's changelog, such admins can turn on the Compliance API themselves in Claude Console and do not need to send a request to their Anthropic account team. The changelog describes it as generally available.

*Do you want to read the Activity Feed?* Check when your Admin API key was created. The Activity Feed is readable only with keys created after the Compliance API is on. The way to start is therefore to enable the Compliance API on the Compliance page in Claude Console first and then, on the Claude API, to create a new Admin API key. A key that predates the change will not work for this purpose.

*Do you want to read chats, files, or projects?* That access needs a Claude Enterprise organization. The requirement is about the kind of organization, so creating a fresh Admin API key does not satisfy it, and neither does turning on the Compliance API in Claude Console.